**Less than a tenth of a cent for a short new turn**

Under $0.001 USD is what a new turn of about 25 tokens adds to the prompt-side cost on a cached conversation of about 101,000 tokens, according to Anthropic's October 2026 Messages API test on Claude Fable 5.1, Claude Opus 5.5, Claude Sonnet 5.5, and Claude Haiku 5.5. The reference point wrote nothing to the prompt cache and read everything, because it duplicated an earlier request byte for byte. That duplicate was the test's unchanged baseline request.